Code that inspects `error_code` on every failed call to the Claude Tag API should handle the field being absent. Looking at a Bundle isn't subject to the checks that block additions for organizations with restricted changes, yet a `403` lacking that field remains possible on any request for one group. In this beta API, available to Claude Enterprise organizations only, that group is organizations that use a customer-managed encryption key (CMEK).